# Claude Approvals limits: per file and per pull request

Claude Approvals applies limits to each policy file (`.claude/approvals.yml`) and, separately, to the group of policy files that one pull request brings in.

## Per file

A file that exceeds any of these is refused.

**Size and structure.** One file holds up to 448 KiB, 512 rules and 512 locals (named definitions, referenced as `"@name"`). No list may exceed 1,024 entries.

**Inside a rule.** A rule takes up to 256 patterns, and `"!"` exclusion items don't count toward that number. Overrides are capped at 16 in a rule and 128 in the file. A `purpose` runs to 1,000 characters, and a condition to 4,096 characters with eight levels of parentheses.

**People and names.**

| Item | Maximum |
| :- | :- |
| `seats` written as a number, or a set's `count` | 16 |
| Sets in one `seats` | 8 |
| Sets under `resolution` | 16 |
| Teams in one list, or across all the sets of one `seats` | 10 |
| Names under one `use` | 8 |

**Classifiers.** A file can name 16 custom classifiers and ask for 32 different classifier runs.

## Per pull request

Files that each pass the limits above can still be too much in combination. A pull request is limited to 64 policy files totaling no more than 1 MiB. Approvals counts those in the changed files' directories and every parent directory, except the root policy file. Three counted files of 400 KiB each are valid individually and exceed 1 MiB together.

Past either limit, the **Claude Approvals** check can show **Action required** with **Too many policy files apply; split the change** or **Policy files too large; split the change**. The remedies are splitting the pull request by directory, or having fewer or smaller policy files.